`POST /projects/{p}/datasets/{d}/tables` creates a table in dataset `{d}` of project `{p}` through the BigQuery REST API. The bigquery-api skill in anthropics/claude-tag-plugins shows a body that names the table, defines its schema, partitions by day on a `ts` field and clusters on fields `a` and `b`:

```json
{"tableReference":{...},"schema":{"fields":[...]},"timePartitioning":{"type":"DAY","field":"ts"},"clustering":{"fields":["a","b"]}}
```

The same endpoint creates a view when the body sets `"view":{"query":"...","useLegacySql":false}` instead of `schema`.